**Tracking a change to a marketplace default**

A new default installation setting on a Claude Enterprise plugin marketplace can change the reported preference of many plugins at once, yet watching plugin timestamps will not reveal it: no plugin's `updated_at` moves. Looking for per-plugin events will not help either, since none are produced. When `default_installation_preference` is changed through the Plugins API, the record left behind is a single event for the marketplace, named `marketplace_updated`.